**The `session.start` hook in Claude Code mods**

`session.start` is an event that a Claude Code mod, a plugin with hook code, can attach a hook to. The hook runs before the first prompt and runs again after a reload. It can register a slash command, load state that an earlier session saved, and finish with `return next(e)`. This JavaScript hook adds `/hello-tabs` and restores a module-level `count` from the persistent `$.store`:

```javascript
on('session.start', async ($, e, next) => {
  await $.command.register({ name: 'hello-tabs', description: 'Open the hello-tabs pane' })
  const saved = await $.store.get('count')
  if (typeof saved === 'number') count = saved
  return next(e)
})
```